**Existing keyless sign-ins after the Console setting is turned off**

Turning off **Allow signing in to apps without an API key** in a Claude Console organization does not end current keyless Claude Code sign-ins at once. Most of them end within eight hours, and some last longer than that. An admin who wants a developer on an API key sooner has them log out and sign in again:

1. Run `/logout` in Claude Code, or `ant auth logout` if `ant auth login` created the sign-in.
2. Run `/login`.
3. Choose **Create an API key**.